An engineer at a hotel group maintains a tool that detects configuration drift across the group's Claude organizations. Its key gets a 403 from the Compliance API's settings endpoint, and he is searching for a way to edit the key's permissions so that he can keep the stored secret.

No such edit exists. The scopes (permissions) of a Compliance Access Key, the `sk-ant-api01-...` key type, are immutable after creation. His key carries only `read:compliance_org_settings`, which is retired, while `GET /v1/compliance/organizations/{organization_id}/settings` requires `read:compliance_org_data`. Moving off the retired scope takes three steps, in this order:

1. Create a new Compliance Access Key with `read:compliance_org_data` selected.
2. Update the integration to use the new key.
3. Delete the old key.